**Confirming that the repair worked**

After correcting the Claude Code managed settings on a designer's computer, Rafael, a support specialist, watched `main.log` and the collector dashboard for an all-clear about the Claude Desktop policy. None came, and he nearly reverted his change.

Neither place shows the recovery. The confirmation is in the Claude Desktop diagnostic report:

1. Read the warning in `main.log` to see which session types it names.
2. Have the user start a new session of each of those types.
3. Generate a diagnostic report.
4. Open `managed-config.txt` in the report.

Once no limit from the policy is missing, `managed-config.txt` no longer lists the warning. If the warning named both Code sessions and sessions in the Claude tab, the designer starts one of each before Rafael generates the report.